**The `suspended` CMEK region status**

`suspended` is one of the region statuses of the `cmek` (customer-managed encryption key) control in Google-managed project data controls, a Claude API beta for Claude on Google Cloud's Agent Platform. It means Anthropic has withdrawn or paused its approval of customer-managed keys for the Google Cloud project, so the region does not apply the control. The status object is `BetaGoogleManagedProjectCMEKRegionSuspended`, with the fields `type` and `effective_external_key_id`.